**Confirming that your own command loaded**

After disabling Claude Code's built-in `/ship` or `/steward` and restarting, you'll want to know that your custom skill or command of that name is now available. The sign to search for is text from your own command, either its description or its first line. To see whether it shows up, enter `/` at the Claude Code prompt.